Questions about how a team is booked, who has time off, how services are allocated, or who reports to whom can be put to Claude when the data sits in a Productive workspace. Viewing bookings, time off and service allocations counts as resourcing, while looking up people, teams, roles and reporting structure counts as people and organization, in the listing for the Productive connector on the Claude marketplace.